**I'm trying out the single agent loop kit with Claude, and I figured it would help if Claude skimmed the answer key before auditing the support desk example. Good idea?**

No. The kit's CLAUDE.md, the instruction file for Claude in the anthropics/single-agent-loop-kit repository, directs Claude to follow `examples/support-desk/RUNBOOK.md` when a person wants to try the kit, and it puts three paths off limits while the audit is under way:

```
examples/support-desk/ANSWER-KEY.md
examples/support-desk/single_loop/
examples/support-desk/example-run/
```

The example is a support agent with a router and six subagents, built so that each subagent has a known right answer. The audit is meant to arrive at its verdicts from the code and the traces, and those three paths reveal the verdicts in advance.